**Reviewing a teammate's Python PR for a SPIRE workload, and it builds the Anthropic client with no credentials at all. Did they forget something?**

Probably not. When spiffe-helper writes the JWT-SVID (the workload's signed SPIFFE token) to a file, the Anthropic Python SDK takes its federation settings from the environment:

```python
import anthropic

client = anthropic.Anthropic()

message = client.messages.create(
    model="claude-opus-5-6",
    max_tokens=1024,
    messages=[{"role": "user", "content": "Hello, Claude"}],
)
```

Check the deployment configuration for the variables that the client reads:

- `ANTHROPIC_IDENTITY_TOKEN_FILE`: the token file's path, such as `/var/run/secrets/anthropic.com/token`
- `ANTHROPIC_FEDERATION_RULE_ID`: the `fdrl_...` ID of the federation rule
- `ANTHROPIC_ORGANIZATION_ID`
- `ANTHROPIC_SERVICE_ACCOUNT_ID`
- `ANTHROPIC_WORKSPACE_ID`

With those set, the empty constructor is the correct code for file-based Workload Identity Federation.